**When is it worth loading more than one Agent Skill in a single Claude API request?**

When the task spans several document types or domains. Typical pairings are Excel data analysis with a PowerPoint presentation, a Word report with export to PDF, and custom domain logic with document generation. The first pairing uses a `container` value like this in Python:

```python
container = {
    "skills": [
        {"type": "anthropic", "skill_id": "xlsx", "version": "latest"},
        {"type": "anthropic", "skill_id": "pptx", "version": "latest"},
    ]
}
```

Leave out any Skill the task won't use, because unused Skills impact performance. A request that only analyzes a spreadsheet needs `xlsx` alone.